Kenji writes a small HTTP wrapper for his company's services, and it drops every request header that is not on an approved list. He wants the wrapper to carry calls that fetch the list of Claude models, so he needs to know which Anthropic-specific headers to let through.

The Claude API's beta List Models endpoint, `GET /v1/models`, accepts three such headers, all optional: `anthropic-version`, a string; `anthropic-beta`, an array of values; and `anthropic-workspace-id`, a string. Kenji adds all three to the approved list, along with `Authorization`, which carries the API key. A basic call sends the version and the key:

```bash
curl https://api.anthropic.com/v1/models \
    -H 'anthropic-version: 2026-10-21' \
    -H "Authorization: Bearer $ANTHROPIC_API_KEY"
```